A ski resort's conditions page pulls a snapshot from the summit webcam, saves a copy, and needs Claude to summarize that exact frame. Since the script already holds the raw bytes, the developer wants to put them in the request itself.

The `base64` source type of the Claude Messages API carries the picture inside the request as base64, an encoding that turns bytes into text. Its `source` object has three fields: `type`, `media_type`, and `data`. In Python, `httpx2` fetches the picture and `base64.standard_b64encode` encodes it:

```python
import base64
import httpx2

image_url = "https://example.com/summit.jpg"
image_data = base64.standard_b64encode(httpx2.get(image_url).content).decode("utf-8")

image_block = {
    "type": "image",
    "source": {
        "type": "base64",
        "media_type": "image/jpeg",
        "data": image_data,
    },
}
```

The `.decode("utf-8")` call turns the encoded bytes into a string. This block goes in the user message's `content` list along with a text block holding the question. `media_type` may also be `image/png`, `image/gif`, or `image/webp`.